The SDK tool runner runs a developer's tools when Claude calls them and handles the request/response cycle. It is supported on Claude Models on Google Cloud, in both the Anthropic managed and the Google managed offerings, and on Microsoft Foundry. On each of these three platforms the supported API is the Messages API, the status is beta, and all models are included. None of the three lists Managed Agents as a supported API for the tool runner.